**Can a website keep a record of a Claude web fetch?**

*Something I'm curious about: when Claude pulls a URL for me under zero data retention, does the site on the other end forget the visit too?*

Not necessarily. The publisher of a fetched website might retain request data, such as the fetched URL and request metadata, according to its own policies.

On the Claude side, the web fetch tool (`web_fetch` on `/v1/messages`) returns the fetched content in the Messages API response. It is eligible for zero data retention (ZDR), both Legacy and the beta Enterprise Frontier Safeguards version, but it isn't HIPAA eligible. For `web_fetch_20260209` and later, ZDR eligibility holds only with dynamic filtering turned off, which you do by setting `"allowed_callers": ["direct"]` on the tool.